**Glossary: The Vocabulary of Managed Agents Memory**

These terms belong to memory stores, a public beta feature of Claude Managed Agents that ships under the `agent-memory-2026-07-22` beta header.

**Memory store.** A collection of small text documents that outlives any individual session. Its scope is the workspace and its ID starts with `memstore_`. A session gains access to a store when the store appears in that session's `resources[]` array.

**Memory.** One text file inside a store, with an ID that starts with `mem_`. A memory is scoped to its store and may hold at most 100KB. Many small memories are preferred over a few large ones.

**Path.** The address of a memory within its store, written like a file location, for example `/formatting_standards.md`.

**Memory version.** A snapshot recorded each time a memory changes. Its ID starts with `memver_`, its scope is the one memory that it describes, and it is immutable.

**Operation.** The `operation` field on a memory version, which names the kind of change. It takes one of three values: `created`, `modified` or `deleted`. Deletion counts as a mutation, so removing a memory produces a version too.

**Audit trail.** The sequence of versions that results from recording every mutation. It lets a developer see how a memory changed over time.

**Rollback and redaction.** Two point-in-time actions that versions make possible. A developer can return a memory to an earlier state or redact a particular past version.

**Archived store.** A store on which `archive` has been called. Sessions that had it attached beforehand stay attached, yet the store refuses any new memory write, and the step cannot be undone.